Before a weekend hackathon, a robotics club's mentor writes a setup checklist for students. Their project is an assistant that kicks off slow firmware builds and keeps chatting while they run, and the mentor wants nobody stuck on setup on Saturday morning.

That project is a client for async tools in Claude Managed Agents (beta, header `managed-agents-2026-04-01`), the feature that lets a client run a slow custom tool in the background and message the agent meanwhile. The checklist has three items:

1. The latest version of the SDK, so students with an older install update it first.
2. A credential that the SDK can find, such as a CLI sign-in.
3. An agent environment.

With these ready, a Python program creates its client like this:

```python
from anthropic import Anthropic

client = Anthropic()
```